**Can a different AWS route avoid the model's retention rule?**

A trivia app's developer wants Claude Opus 5.6 for writing questions and notices that the model comes with a requirement to keep data for a period. In a comparison table of Amazon Bedrock and Claude Platform on AWS, she wonders whether one column escapes it.

Neither does. Claude Opus 5.6 is one of the Covered Models, and the data retention requirement for Covered Models applies on both platforms. Picking one over the other leaves it in place.

On Claude Platform on AWS, Covered Models require 30-day data retention unless the organization qualifies to use them under Zero Data Retention (ZDR). The Anthropic account representative can say whether it qualifies. An organization that doesn't qualify can keep workloads that need ZDR on a model without this requirement.